### Stale tools from a server on revision 2026-07-28

If a Model Context Protocol (MCP) server on protocol revision 2026-07-28 has changed but Claude Code still has the tools, prompts, and resources it fetched last, reconnecting the server in the `/mcp` panel brings in the changes faster than waiting. The wait can be long: after repeated closures, the next attempt may come roughly six hours later, or Claude Code may give up for that connection. What is closing is the held-open stream over which the v2 runtime receives `list_changed` notifications, a stream that Claude Code ordinarily reopens each time it closes.